Telling the Claude API which service account to return takes one string, the account's `svac_...` ID, written into the last segment of the URL. A version header may accompany the request, but it is optional:

```
GET /v1/organizations/service_accounts/svac_01SDCCSbTxrXDpWc1phhtcfK
anthropic-version: 2026-10-21
```

In the Get Service Account endpoint, that URL segment is the path parameter `service_account_id` and the optional string header is `anthropic-version`. The caller still needs an `org:admin` OAuth access token, not an Admin API key.